When a user of the Leadfeeder plugin asks Claude "what should I work on today", the intended answer is a prioritised daily brief of website visitor companies drawn from Leadfeeder. Two measures set the order: engagement signal and ICP fit, that is, fit with the user's ideal customer profile. The skill that produces this ranked brief is `daily-visitor-brief`, shown to users as Daily Visitor Brief.